No API key appears in the Python code below, which calls Claude Sonnet 5.6 in Microsoft Foundry using Microsoft Entra ID. Once Entra ID is enabled for the resource, `DefaultAzureCredential()` and `"https://ai.azure.com/.default"` go into `get_bearer_token_provider`. The resulting provider reaches the client through the argument `azure_ad_token_provider`. Use your deployment name for `model` if you customized it.

```python
from anthropic import AnthropicFoundry
from azure.identity import DefaultAzureCredential, get_bearer_token_provider

token_provider = get_bearer_token_provider(
    DefaultAzureCredential(), "https://ai.azure.com/.default"
)
client = AnthropicFoundry(
    resource="example-resource",
    azure_ad_token_provider=token_provider,
)
message = client.messages.create(
    model="claude-sonnet-5-6",
    max_tokens=1024,
    messages=[{"role": "user", "content": "Name three rivers."}],
)
print(message.content)
```